**`display` defaults and limits with Claude's thinking**

`display` is a setting inside the Claude API's `thinking` field that chooses how much of Claude's reasoning a response shows. Its default differs by model. Many models default to `"omitted"`, which returns thinking blocks that have a signature and no text, while `"summarized"` asks for a summary. Using thinking also places limits on a request. For example, adaptive thinking, where Claude can skip thinking on requests that it can answer directly, takes no token budget. Sending one produces this 400 error:

```text
thinking.adaptive.budget_tokens: Extra inputs are not permitted
```